A `required` or `optional` line in an `Anthropic::BaseModel` subclass has a fixed order: the declaration word, the field name as a symbol, the type, then any extra keywords. The Claude Ruby SDK uses these classes as schemas for structured outputs, Claude's responses that follow a JSON schema. Keywords such as `doc:`, `min_items:` and `max_items:` come after the type, within the same declaration.

```ruby
class FamousNumber < Anthropic::BaseModel
  required :value, Float
  optional :reason, String, doc: "why is this number mathematically significant?"
end
```